Numbering proposals by hand invites race conditions and number conflicts. The Model Context Protocol project avoids them by giving each proposal, called a SEP, the number of the pull request that introduces it. Issue numbers play no part. Reusing the PR number also makes a proposal traceable to its discussion and leaves one thread for review. The convention is defined in SEP-1850, the PR-Based SEP Workflow process proposal of 2025-11-20, a Final document that does not include subsequent protocol changes.